A team leader in a bookkeeping firm runs a short meeting every morning. She keeps losing the first ten minutes to asking each person what they are working on, what is waiting for a second look, and what might slip past its date.

The workflow features of the Dext connector for Claude let her arrive with those answers. The connector reads the firm's data from Dext, a bookkeeping automation platform, and tracks flows by status, due date or assignee. It shows what is in progress, in review or at risk across the practice. Before the meeting she can ask Claude which flows are at risk, which are in review, or which are assigned to a particular colleague. Every tool in the connector is read-only, so these questions leave the flows unchanged, and she sees only clients that her Dext permissions already allow.